# What a restore does to records and environment keys

A database restore of self-hosted Claude Managed Agents returns stored state to the moment of the backup. Agents, environments, vault credentials and sessions appear as they were then. An operator has to repeat each later change by hand. An agent archived after the backup, for example, must be archived a second time.

Environment keys, which workers use to authenticate, revert too, and this has two effects. A key revoked after the backup is valid again. A key created after the backup no longer exists.

The `cma-server-admin` tool repairs both. Run it from the top directory of the old release's archive, where the old release is the one that the backup came from. The restored server should be running without its sandboxes and reachable at `http://127.0.0.1:8400`. Each command receives the API key through a pipe, together with `-key-file -`.

Start with an inventory. `ant beta:environments list` gives the environment IDs, and you run `list-keys` once per ID:

```bash
echo "$ANTHROPIC_API_KEY" | ./cma-server-admin list-keys \
  -base-url http://127.0.0.1:8400 -env env_01595EKxaaTTGwwY3kyXdtbs \
  -key-file - -all
```

For every key that you had revoked, revoke it again by passing its ID as `-key-id`:

```bash
echo "$ANTHROPIC_API_KEY" | ./cma-server-admin revoke-key \
  -base-url http://127.0.0.1:8400 -env env_01595EKxaaTTGwwY3kyXdtbs \
  -key-id etok_01AbCdEfGhIjKlMnOpQrStUv -key-file -
```

When a key that you created for your own workers is absent from the list, create a replacement and give it to them:

```bash
echo "$ANTHROPIC_API_KEY" | ./cma-server-admin mint-key \
  -base-url http://127.0.0.1:8400 -env env_01595EKxaaTTGwwY3kyXdtbs -key-file -
```